The Linked Billing Beta Terms are the terms that set out how customers are charged under Linked billing, a beta feature on the Claude API. In practice, the developer's back end marks which requests a linked customer pays for. Anthropic then bills those requests to the customer's Claude organization and leaves them off the developer's bill. Pricing follows the customer's own rates.